A cleanup routine at a moving company erases any cached Slack channel or workspace ID the moment a request for it returns `404`. One night it wipes the entire cache.

That rule is too eager for the Claude Tag API, which is in beta for Claude Enterprise organizations. A stored ID does stop resolving when its channel or workspace was removed or was given another ID. But a `404` can also have nothing to do with the ID, as when the beta header is missing.

A safer routine lists the workspaces first. If that call fails too, the cached ID might still be valid, so the routine keeps it and the listing error gets fixed. If the list comes back, the routine looks up the current ID: it finds the workspace in the list, or finds the channel by Slack's own IDs, and updates the cache.